A homebrewer already has a password for a batch-tracking app, but never gets to type it. The app's server asks Claude who the brewer is, receives a refusal, and instantly forwards that refusal, ending the connection attempt.

Forwarding comes too early. In connector sign-up with Claude (signing in with Claude is in beta), two requests are nested. Claude's request asks your authorization server for access to the account, and your sign-in request to `auth.claude.com` asks for the person's identity. When the inner one returns `access_denied`, the outer one stays alive:

1. Keep Claude's saved request.
2. Show your login page, and include a way to cancel.
3. Only if the person cancels, redirect to Claude's `redirect_uri` with `error=access_denied` and Claude's `state`.

A brewer who logs in with a password instead moves on to your permission screen, where they can allow Claude access.